**New to this. Can someone show me a small hook that stops deletes against our git server through the self-hosted Agent Proxy?**

This request hook blocks `DELETE` requests to `git.example.com` or to any IPv4 address, and passes everything else on:

```sh
#!/bin/sh
read -r method target _ || exit 1
host=${target#*://}
host=${host%%[:/]*}
case "$host" in
git.example.com) ;;
*[!0-9.]*) exit 0 ;;
esac
if [ "$method" = DELETE ]; then
  echo "deletes are blocked by our proxy rules" >&2
  exit 2
fi
exit 0
```

It reads the request line from standard input and extracts the host. Exit 2 blocks with a 403, and exit 0 passes the request to Anthropic's check.

The script has one assumption. `SELF_HOSTED_AGENT_PROXY_STRIP_HEADERS` must name `X-HTTP-Method*`, `X-Method-Override`, `X-Original-*`, and `X-Rewrite-URL`, the override headers from which a server can take the method or path.